Every time a community theatre's director revises the script, the rehearsal assistant uploads a fresh PDF for Claude, and outdated drafts pile up. Files stored with the Claude Platform Files API persist until they are deleted or reach an optional expiry, and an organization has 1 TB of total storage.

Removing a draft takes one call in Anthropic's Python SDK: pass the file's ID to `client.files.delete`. The ID can be a literal string saved from an earlier run:

```python
client.files.delete("file_011CNha8iCJcU1wXNR6q4V8w")
```

It can also come from an upload result that is still in scope:

```python
uploaded = client.files.upload(
    file=("script.pdf", open("script.pdf", "rb"), "application/pdf"),
)
client.files.delete(uploaded.id)
```

Deleting costs nothing. These calls need SDK 0.124.0 or later and no beta header, and the Files API isn't available on Amazon Bedrock or Google Vertex AI.